**Make this the current version**

**Make this the current version** moves an uploaded plugin or skill forward again after it has been reverted in a Claude Team or Enterprise organization. An Owner finds it in the menu of a newer version, in the item's **Version history** in **Organization settings**. The newer versions are still there to choose from because a revert deletes nothing and every version stays in the list.